**`computer_20251124` and `computer_20250124`: which models refuse them**

`computer_20251124` is an earlier, beta computer use tool. Claude Opus 5.5 and Claude Sonnet 5.5 still accept it on Amazon Bedrock, but on the Claude API and Google Cloud they accept only `computer_toolset_20260801`. Claude Fable 5.2 and Claude Mythos 5.2 reject `computer_20251124` everywhere except Bedrock. The older `computer_20250124` is rejected on every platform by Claude Sonnet 5.5, Claude Fable 5.2 and Claude Mythos 5.2. The latter two models take the toolset wherever computer use is offered.